**Q: How do I write on or off for `advisor` and `subagents` in `anthropic_beta_agent`? Is it a boolean or something else?**

Each is expressed as a nested block. In the Anthropic Terraform provider, both settings sit under `multiagent.multiagent_20261001`, and each has two optional nested blocks named `enabled` and `disabled`. `advisor` governs whether the session's primary thread can consult an advisor model, and `subagents` governs whether the agent can spawn session threads. This configuration turns both off:

```terraform
multiagent = {
  multiagent_20261001 = {
    advisor   = { disabled = {} }
    subagents = { disabled = {} }
  }
}
```

The `disabled` blocks have no attributes. The `enabled` blocks can carry more: `advisor.enabled` accepts an optional `model`, and `subagents.enabled` accepts optional `inline_agents` and `predefined_agents`.